**Attaching something from a mobile device**

To send Claude a file from the iOS or Android app, tap "+" and pick one of the upload options it shows. Android users of Claude choose among "Files," "Photos," and "Camera." The same three appear in Claude for iOS, with one difference in wording: if "Files" isn't there, look for "Add files," which is the label that some iOS versions use.